**Q: Claude in Chrome extension won't let me sign in. Ideas?**

These steps cover both sign-in and installation failures:

- Verify that you have an active paid subscription. Claude in Chrome is available on Pro, Max, Ultra, Team, and Enterprise.
- On a Team or Enterprise plan, confirm with your admin that the extension is enabled for your organization.
- Clear your browser cache and cookies for claude.ai.
- Sign out of your Claude account and sign back in.

The admin check applies only to Team and Enterprise. If you're on Pro, Max, or Ultra, the remaining three steps are the ones to work through.